# Design note: Claude Code on shared Linux hosts, virtual machines and Alpine

A team plans to run Claude Code on x64 Linux virtual machines, some with the program installed on network storage and some running Alpine Linux. Three properties of the native binary shape the plan.

## The executable must stay readable

A running Claude Code session can exit with `Bus error` if it loses the ability to read its own executable from disk, for instance when the file is truncated, or deleted on network storage, mid-session. Installs on network storage should therefore follow Claude Code's network-storage install procedure, so that an upgrade does not remove a binary that live sessions still need. An affected user continues by starting a new session.

The crash output can mislead whoever triages it. The runtime may print `panic(main thread): Bus error at address` and `oh no: Bun has crashed. This indicates a bug in Bun, not your code.` When the executable became unreadable, that file is the origin of the crash and Bun is not at fault. Sometimes no report appears, because the code that prints it was unreadable too.

## Guests must see SSE4.2

The x64 Linux binary requires the SSE4.2 instruction set. Older processors lack it and virtual machines can conceal it from the guest, and either case produces `Illegal instruction`. Each VM gets this check, where no output means SSE4.2 is absent:

```bash
grep -m1 -ow sse4_2 /proc/cpuinfo
```

## Musl systems need the musl binary

If a host that uses the musl C library ends up with the glibc binary, the installation is removed and the install command is rerun, which installs the musl build. On Alpine Linux, the packages listed in Claude Code's Alpine Linux setup instructions are installed before that rerun.